**Q: Quick one: full list of places where Claude Sonnet 5.6 is offered?**

Claude Sonnet 5.6, model ID `claude-sonnet-5-6`, was released on December 21, 2026 on six platforms:

1. The Claude API
2. Amazon Bedrock (`bedrock-runtime`)
3. Claude Platform on AWS
4. Claude Models on Google Cloud (Anthropic managed)
5. Claude Models on Google Cloud (Google managed)
6. Claude in Microsoft Foundry

Amazon Bedrock and Claude Platform on AWS are separate entries, and so are the two Google Cloud offerings. If you are moving existing Claude Sonnet 5.5 code to the new model, that code can break, so go through the Claude Sonnet 5.6 migration checklist before you switch.